**Q: Removed a user from our org last week. Their Claude Security project still lists them as owner. Bug?**

Check whether the project is paused, because that would explain it. In Claude Security, which is in beta on Enterprise plans, a project normally moves to a new owner when its owner is removed from the organization: someone with the Full role on the project, or failing that the Primary Owner or an Owner. A paused project is the exception and holds on to its old owner.

Two things end that state. Ownership changes when scanning resumes, or when a person with the "Manage all projects" permission transfers the project. If you want to leave scanning paused, ask someone with that permission to do the transfer.